**Inputs and results share one folder in a Claude Managed Agents sandbox, right? I figured the agent would drop its cleaned CSV beside the original and I'd collect it from there.**

They use two different directories. In Claude Managed Agents (beta), the sandbox keeps them apart like this:

- **Input:** mounted files are rooted under `/mnt/session/uploads/`. A file resource with `mount_path` set to `/data.csv` is read at `/mnt/session/uploads/data.csv`.
- **Output:** files that the agent writes to `/mnt/session/outputs/` show up in the Files API list scoped to that session, and you download them from there.

Mounted files are read-only copies, so the agent can't modify your original upload. Have it write the cleaned CSV under `/mnt/session/outputs/` if you want to retrieve it.